To give a custom Claude Code subagent its instructions, write them in the markdown body or the `prompt` field; Claude Code adds environment details after them, and the result is the subagent's system prompt. To have a skill's entire content present from the start, name it in the `skills` field, which makes it a preloaded skill. This describes subagents that aren't forks, and Claude Code's built-in agents start with no preloaded skills.